Before letting an assistant store details of her unfinished novel, Leila wants three answers: whether her text will train someone's model, where it gets sent, and whether she can have it removed.

The Claude marketplace listing for Vertiso Memory, a memory layer for AI agents, addresses each point in its maker's own words. It states: "Your data is yours. We do not train AI models on your content." Memories do go to outside parties: according to the listing, they are sent to third-party LLM (large language model) providers solely for retrieval and synthesis, under those providers' standard no-training API terms. On removal, the listing says memories are deletable upon request. Leila should read these as the maker's statements about Vertiso Memory, including its disclosure that her stored memories would be sent to third-party providers for those two purposes.